**`ANTHROPIC_AUTH_TOKEN` with cloud provider gateways**

`ANTHROPIC_AUTH_TOKEN` carries the gateway's own token when Claude Code reaches Amazon Bedrock, Google Cloud's Agent Platform, or Claude Platform on AWS through an LLM gateway (an organization's proxy to the model provider). Claude Code sends it as an `Authorization: Bearer` header. A credential in another scheme or header goes in `ANTHROPIC_CUSTOM_HEADERS` instead. In both cases, keep the provider's skip-auth variable set, which stops signing with cloud credentials. Without it, Claude Code removes any `Authorization` header that `ANTHROPIC_AUTH_TOKEN`, `ANTHROPIC_CUSTOM_HEADERS`, or an `apiKeyHelper` (a command that fetches the credential) would add.

```bash
export CLAUDE_CODE_SKIP_BEDROCK_AUTH=1
export ANTHROPIC_AUTH_TOKEN=your-gateway-token
```